"Newer or older, they're all Claude, so they share notes." A product manager for a language-exam essay grader says this while planning to spread long grading sessions across whichever model has capacity.

The Claude API is stricter. A replayed `thinking` block, meaning reasoning from an earlier turn sent back in a request, can be read by the model that produced it or by one of a fixed set of other models. This test is called the model check. Claude Fable 5.1 reads thinking from Claude Opus 5 and Claude Fable 5, while those two cannot read Claude Fable 5.1's thinking.

Before pairing models, the team should consult "Which model switches keep the reasoning on the Claude API" on Anthropic's Preserved thinking page, which lists who reads which blocks. An unreadable block is dropped, not rejected, as of 2026-09-03, so a poor pairing raises no error.